On a brand-new laptop, an engineer at a pottery class booking site installed the `ant` CLI for one purpose: an `org:admin` login to set up federation issuers through Claude Platform's Admin API. The task is complete, and `ant profile list` shows nothing but `admin`.

The usual cleanup after such a session is to unset the token and switch to another profile with `ant profile activate`. Here no other profile exists, which is the one case for a full logout:

```bash
unset ANTHROPIC_AUTH_TOKEN
env -u ANTHROPIC_BASE_URL ant auth logout --all
```

The `--all` form is broad. It removes every `ant` profile and every credential, not just the admin one. A teammate with a daily development profile on her machine should therefore not copy this command, since it would wipe that login as well. She activates her other profile instead.